Menu costing for a restaurant group runs as two agents: one asks the company's own backend for supplier prices, and the other spends a long time analyzing past sales. The backend deals with price requests only after the whole job goes quiet, so the pricing step lags badly.

The delay follows from how status works in Claude Managed Agents (beta, header `managed-agents-2026-04-01`). A session goes `idle` only when none of its threads is `running`. While the sales agent keeps working, `session.status_idle` doesn't arrive, and it can come long after the pricing subagent's call.

The client doesn't have to wait for it. The server cross-posts the subagent's `agent.custom_tool_use` event to the primary thread at `/v1/sessions/{session_id}/events/stream`, and the client can act on each call's outcome as soon as that event arrives. Results go back as `user.custom_tool_result` with `custom_tool_use_id`.